**Users authenticate fine at our IdP, then the return trip to Claude apps gateway dies. Safari says "this sign-in link has expired" and Chrome shows a CSP error. Are our links just timing out too fast?**

The Safari wording is misleading here, because both messages come from the way the identity provider (IdP) delivers the authorization code. It is using `response_mode=form_post`, which auto-submits the code to the gateway's `/oauth/callback` as a cross-origin POST. That delivery fails, showing up as a Content Security Policy (CSP) error in Chrome and as the expired-link message in Safari.

The gateway asks for `response_mode=query` in its sign-in request. The fix is on the IdP side: make sure it honors that requested mode when returning the code.